MCP tunnel releases is the page that supplies four values for a Claude Enterprise tunnel install: the chart version, plus the digests of the chart, the gateway image, and the client image. Every digest begins with `sha256:`. These values replace the placeholders, such as `<chart-digest>`, `<gateway-digest>`, and `<client-digest>`, in the cosign verification command and in the deployment steps that follow it. The registry is the wrong place to read them from, because older signed releases pass the signature check as well.